A product designer named Wen is drawing the approval screen for a photo library's sign-in service. Several desktop AI tools send users back only to an address on their own machine, and she assumes the published client description already proves which tool is asking.

That assumption fails. Under the Model Context Protocol (MCP) authorization specification (2026-07-28), Client ID Metadata Documents, the client metadata that an authorization server fetches, cannot by themselves prevent `localhost` URL impersonation. A redirect URI is the address to which the user is sent after authorization. When a client's redirect URIs are `localhost`-only, the authorization server SHOULD display additional warnings, so Wen adds a warning state to her screen. The authorization server MAY also require additional attestation mechanisms for enhanced security, which is optional. Separately, it MUST clearly display the redirect URI hostname during authorization.